To browse the agents and sessions on your own self-hosted Claude Managed Agents server, go to the address where your applications call its API and open it in a browser. What loads is the server's own console. It is not the Claude Console at platform.claude.com, the two are distinct products, and the self-hosted one displays nothing beyond what is on your server.